**Where to set `allowedTools`, `ignorePatterns`, `env` and `todoFeatureEnabled`**

Someone configuring `allowedTools`, `ignorePatterns`, `env` or `todoFeatureEnabled` for Claude Code should put them in `settings.json`. These options had been deprecated in `.claude.json` and were later taken out of that file's configuration altogether. IDE users got a separate improvement at the same moment: dragging and dropping files and folders into the chat. The version that did both was Claude Code 2.0.8.